`max_tokens` on Claude Haiku 5.5 is shared between thinking and the text of the answer, because thinking tokens count toward it. Values inherited from Claude Haiku 4.5 code are still valid. A small one, however, can make the response stop after a `thinking` block and before any text appears. Adaptive thinking is on by default for this model, so the effect can show up in requests that never mention thinking.